**Writing my first Claude Code policy helper. What flags does it receive, and where do I send the result?**

It receives none. Claude Code launches the executable named in `policyHelper` with no arguments. It does set `CLAUDE_CODE_VERSION` in the helper's environment, so your program can read that variable.

Send the result to stdout as a JSON envelope, with the settings under a `managedSettings` key:

```json
{
  "managedSettings": {
    "permissions": { "deny": ["Read(//etc/secrets/**)"] }
  }
}
```

Claude Code caps what it reads at 1 MiB, and writing more than that fails the run. Stdout must be a single JSON object, so keep log lines out of it.